Carlos runs a small electrical contracting firm, and the end of the month means evenings at the kitchen table. Some customers have not paid, his crew's wages have to be sorted, and an agreement for a new job is still not ready to go out.

Claude Duet, the proactive agent that Anthropic offers as a research preview, takes on some of the work of running a business, and Anthropic's examples match all three of his chores. It can find unpaid invoices and draft the reminders. It can prepare payroll for the user to review. It can get contracts ready to send. In each case the work described is preparation: the reminders are drafts, the payroll comes back for Carlos to look over, and Claude Duet asks before sensitive operations like sending messages or paying. He would hand over each task by message.